A game studio uses Claude to write dialogue for side characters, and its cost search over model and effort combinations has settled on a winner. The lead developer still wants to run a few more combinations "to be sure", and he is curious how quality looks elsewhere in the grid.

The search he ran is the model×effort walk of an eval-driven cost-reduction search, where each pairing of a Claude model and an effort level is a cell. It ends when no unprobed cell projects under the cost of the incumbent (the best configuration so far) and the extension trigger, the signal for continuing, is quiet. Past that point, more probing for reassurance is not warranted, because no remaining cell is projected to be cheaper.

His curiosity has a sanctioned outlet: the declared quality-reference cell, a combination designated as a quality comparison point. Running that cell is how he buys information outside the walk.